# How to Hand a Task to Claude Cowork

These steps cover a first task in Claude Cowork, the mode of the Claude desktop app for delegating work to Claude.

1. **Pick work you would otherwise do yourself.** People arriving from Chat, Claude's conversational mode, tend to type a question, read the reply, follow up and iterate. Cowork supports that pattern, but it gives you the most on work you would normally do, as opposed to work you would normally ask about.
2. **Point Cowork at a folder on your computer.** The finished deliverable is saved back to this folder.
3. **Connect the apps where your work lives.** Examples include Gmail, Slack, Google Drive and your calendar.
4. **Describe what you want done.**
5. **Read the plan.** Claude shows you its plan before it starts.
6. **Let Claude work, and respond when it asks.** Claude goes through the steps using the tools and files it needs. By default it asks before actions that matter, namely sending, deleting and sharing. You can steer it at any point along the way.
7. **Collect the result.** Open the folder to find the deliverable.

**Away from the desktop app:** Cowork can also run in the cloud, which lets you start tasks and check on them from the web and from the Claude mobile app. Cloud Cowork is in beta and is available only on eligible plans.